**Q: I'm new to MCP Apps. My shopping list UI already shows up inside Claude. Can a button in it ask Claude to do something, like plan meals?**

Yes. An MCP App that already renders in Claude can send Claude a message from its view, which is one rendered instance of the app's UI in Claude. The feature is meant for the moment when a user acts in the app and needs Claude to do something. In your case, the user clicks a button and the view asks Claude to plan dinners from the list. The view's script sends the message with `app.sendMessage`. Claude acts on it only with the user's agreement, so unless the user has already agreed to your app's messages, they allow the message or send it themselves from their message box.